**Briefing: Shopify's Black Friday webinar with Farhan Thawar**

*Title:* "Engineers, agents, and Black Friday: what Shopify learned at peak"
*Listed on:* claude.com
*Date and time:* December 3, 2026, 11:20–11:50 AM PT
*Speaker:* Farhan Thawar, VP and Head of Engineering at Shopify
*Series:* Guest Lecture Series on Engineering Leadership

In this half-hour session, Thawar shares what the Black Friday weekend showed about three things at Shopify: its systems, its people and its agents.

The event listing sets out why the weekend matters. Every Black Friday, it says, millions of merchants run their biggest weekend on Shopify. It also names something about "this year": AI agents shop alongside those merchants' customers. The "peak" in the title refers to this Black Friday weekend.

Preparation began well ahead of the weekend. By the listing's account, Shopify's engineers spent nine months getting the platform ready, and they had help from agents of their own. Two jobs are named for those agents. They review deploys, meaning releases of code changes, and they suggest load tests, which check how a system holds up under heavy traffic.

A disclaimer accompanies the talk, which is a guest lecture: "The speaker's views are their own and don't represent Anthropic." Claims made in the session about Shopify's preparation or its agents should therefore be attributed to Thawar rather than to Anthropic.